**Prompt rebuilding on Bedrock, Agent Platform and Foundry in older versions**

On Claude Code releases earlier than v2.1.268, a session running on Amazon Bedrock, Google Cloud's Agent Platform, or Microsoft Foundry built its system prompt anew for each request instead of reusing a recorded one. The same was true of any other session that doesn't fetch feature flags. A Claude Agent SDK app couldn't change this through the option that normally governs recording, because `snapshot` did nothing in those sessions.